**Choosing the bucket while creating the workspace**

Some organizations pick their customer-owned bucket during workspace creation in the Claude Console instead of editing a workspace that exists. They start a new workspace and, as part of creating it, choose both the **Enterprise Frontier Safeguards** card and the bucket (the feature is in beta). This route is for organizations that are on Claude Platform on AWS and have a Legacy Zero Data Retention (ZDR) arrangement.